A museum's digital team launched a nightly cataloguing agent with no spending limit. Now they want one, except during an upcoming exhibition week, and the developer expects to delete and rebuild the recurring job for each change.

Rebuilding is unnecessary. The job is a scheduled deployment in Claude Managed Agents (beta header `managed-agents-2026-04-01`), a cron schedule that creates one session per firing. Its budget update rules differ from a session's: `budget` is accepted on update as well as on create. An update can add a $20 cap, with `amount` written in cents:

```json
{"budget": {"type": "limit", "max_list_cost": {"amount": "2000", "currency": "USD"}}}
```

Before exhibition week, another update clears the cap:

```json
{"budget": null}
```

Clearing is reversible, so the first object can be sent again afterwards. Each change takes effect from the next fired session, and sessions already running keep their cap.